**Q: Quick sanity check before I configure my Zoom app: Zoom Room account settings use an `account_settings` scope, with admin and master versions for both get and update?**

Correct. The granular OAuth scopes reference in the partner-built Zoom plugin, from Anthropic's knowledge-work-plugins GitHub repository, lists four scope strings for the two Zoom Rooms Account settings endpoints:

```
zoom_rooms:read:account_settings:admin
zoom_rooms:read:account_settings:master
zoom_rooms:update:account_settings:admin
zoom_rooms:update:account_settings:master
```

The two `read` scopes belong to Get Zoom Room account settings, and the two `update` scopes belong to Update Zoom Room account settings. The similarly named endpoints Get Zoom Room settings and Update Zoom Room settings use a different resource, `room_settings`.